"Zero errors this week," reports the dashboard of a retry layer shared by several insurance-quote bots. The layer catches a certain 400 response from the Claude API, patches the request, resends it, and tells no one. The bot teams have no idea that their saved conversations contain an edit.

That 400 comes from the prefix check. On models with preserved thinking, such as Claude Sonnet 5.5 and Claude Opus 5.6, changing the system prompt, tools, or an earlier message can invalidate the thinking that follows, and the request can be rejected. A library, proxy, or gateway should not hide this error from its callers.

Recovering on a caller's behalf is allowed, but the layer must say that it did so. The caller's history still holds the change, and patching one outgoing request doesn't remove it. The retry layer should either return the 400 or report the recovery.